Two paths exist for specification work on skills in the Model Context Protocol (MCP). When the Skills Over MCP Working Group needs a related change to the core protocol, it submits a proposal through the SEP process. Someone who wants to see how the Skills extension itself has changed should instead read the decision log, found in the modelcontextprotocol/ext-skills repository as `docs/decisions.md`.